An organization owner at a transit agency has a list of requests from staff. One group wants Claude to look things up online, another wants it to reach an internal ticketing system, and the developers have questions about command prompts. She wants to know whether these are handled in different places.

In Claude for Government, they sit together in the **Integrations** category. She opens the **Config** page in the admin portal and picks **Integrations** in that page's sidebar. Its tool and connector cards and related settings cover connectors, plugins, and the tools Claude can use, including **Web search**, **Web fetch**, **Shell commands**, **Bypass-permissions mode**, and **Auto mode**. Tenant administrators and organization owners manage these settings, each at the tenant or organization level unless noted otherwise. Where a setting lists a minimum product version, earlier versions ignore it.